A pub-quiz app wants a Claude agent to fact-check tonight's 60 questions. The developer plans to send one message per question at startup, preceded by a system-level note about the quiz's tone.

Both parts of the plan collide with the rules for `initial_events`, the array that seeds a Claude Managed Agents session at creation. It holds at most 50 events, and each must be a `user.message` or a `user.define_outcome`. A `system.message` is not accepted there, even though the `initial_events` of a scheduled deployment does accept one.

The questions can be grouped, for example one `user.message` per round, which brings the count well below 50. The note on tone belongs in the agent's `system` prompt. If it applies to tonight only, the session's `agent` field can use the `agent_with_overrides` form to override `system` for that session alone.